**A typo that only production could see**

A mistyped model ID that appears solely in production configuration can break a deployed app while local testing looks fine. That was the fault in a sample chatbot, where the live environment ended up with an invalid model identifier. Claude, running in an automated debugging workflow, traced the error to the typo, worked out the correct format for the ID and edited the configuration file. The case comes from Claude Academy's Claude with Amazon Bedrock course.